If a subagent's text is not previewing, check which Claude Managed Agents endpoint the client is reading. Two endpoints accept the beta `event_deltas[]` parameter that turns on incremental text. One is the session-level stream at `GET /v1/sessions/{session_id}/events/stream`, and the other is scoped to a single thread. A subagent's previews are delivered on its own thread, so the request to make is `GET /v1/sessions/{session_id}/threads/{thread_id}/stream` with `event_deltas[]` added. That endpoint is the session thread stream.